# Worked Example: From an Empty Memory Store to a Memory Version

This example follows the order in which a developer might call the memory endpoints in the Claude API beta reference. A memory store is the container, memories are nested inside it, and memory versions are also addressed under the store. Request bodies are omitted.

**Step 1: create the store.** A POST to the collection creates a memory store, and a GET on the same path lists memory stores.

```
POST /anthropic/v1/memory_stores
GET  /anthropic/v1/memory_stores
```

**Step 2: add a memory.** The memories path includes the store's identifier. POST creates a memory there, and GET lists memories.

```
POST /anthropic/v1/memory_stores/{memory_store_id}/memories
GET  /anthropic/v1/memory_stores/{memory_store_id}/memories
```

**Step 3: work with that one memory.** Adding `{memory_id}` selects a single memory. The developer retrieves it with GET, updates it with POST, and deletes it with DELETE.

```
GET    /anthropic/v1/memory_stores/{memory_store_id}/memories/{memory_id}
POST   /anthropic/v1/memory_stores/{memory_store_id}/memories/{memory_id}
DELETE /anthropic/v1/memory_stores/{memory_store_id}/memories/{memory_id}
```

**Step 4: look at versions.** Here the developer leaves the memory's own path. The `memory_versions` segment follows the store identifier, and no `{memory_id}` appears in these paths. The first call lists memory versions and the second retrieves one.

```
GET /anthropic/v1/memory_stores/{memory_store_id}/memory_versions
GET /anthropic/v1/memory_stores/{memory_store_id}/memory_versions/{memory_version_id}
```

POST has two jobs in this sequence. Sent to a collection path such as `/memory_stores` or `/memories`, it creates something. Sent to the path of one memory, it updates that memory.